The example text for Section 10.1.9.1 of the NIH/FDA clinical trial protocol template, found in Anthropic's anthropics/healthcare repository, opens by assigning duties at the site. Data collection is the responsibility of the site's clinical trial staff, working under the supervision of the site investigator. It then reads: "The investigator is responsible for ensuring the accuracy, completeness, legibility, and timeliness of the data reported." The template provides this wording as a guide, to be customized as needed.